Ingrid is writing a history of her town's harbor. She has a paid Claude plan and wants one place where her documents, her chats about the book and her standing instructions stay together, apart from everything else she asks Claude.

Claude Projects provide that. Anthropic's "Skills explained" guide, dated March 5, 2026, describes Projects as self-contained workspaces with their own chat histories and knowledge bases, available on all paid Claude plans. Each project includes a 200K context window. Within it Ingrid can upload documents, provide context and set custom instructions, and those instructions apply to all conversations in that project. The guide attaches one caution for people who also work in Anthropic's coding tool: in Claude Code, projects now work differently.